Professor Nakamura leads a university study and has mostly seen company protocols, whose covers call the document the company's property. She asks whether her draft will carry the same wording.

In the clinical-trial-protocol skill for Claude Code, from Anthropic's `anthropics/healthcare` repository, the Step 2 Clinical Protocol Foundation subskill tells Claude to put a confidentiality statement on the title page, declaring the protocol document confidential. It offers this example:

"THIS PROTOCOL AND ALL OF THE INFORMATION RELATING TO IT ARE CONFIDENTIAL AND PROPRIETARY PROPERTY OF [SPONSOR NAME]."

That sentence is an example rather than fixed text. Claude is told to adapt the statement depending on whether the trial is academic, NIH, or industry-sponsored, so for Professor Nakamura's study it should be adapted to academic sponsorship.